**Briefing: the clarifying-questions phase of /plugin-dev:create-plugin**

**What it is.** Phase 3 of `/plugin-dev:create-plugin`, the plugin-dev toolkit's guided command for creating Claude Code plugins, is titled Detailed Design & Clarifying Questions. It follows component planning and precedes implementation. The command flags it as critical, calls it one of the most important phases, and says it must not be skipped.

**The principle behind it.** Among the command's core principles is an instruction to surface all ambiguities in a plugin's purpose, triggering, scope and components. Claude is to put specific, concrete questions to the user rather than make assumptions, and to wait for answers before implementing. Phase 3 applies that instruction component by component.

**How it runs.** Claude reviews each item in the component plan and identifies what is still underspecified. It then presents all of the questions to the user, organized into one section for each component type, and pauses until answers arrive.

**What gets asked about hooks, MCP and settings.**
- Hooks, which provide event-driven automation: Which events apply? Is the hook prompt-based or command-based? What are the validation criteria?
- MCP (Model Context Protocol) integration with external services: What type of server is it? How is authentication handled? Which tools are involved?
- Settings, the user's configuration: What fields exist? Which are required and which optional? What are the defaults?

**When the user defers.** A reply of "whatever you think is best" does not end the questioning. The command tells Claude to respond with specific recommendations and to get the user's explicit confirmation.

**What it produces.** The phase's output is a detailed specification for each component in the plan.